**Hi! First project with tools here. I'm getting little scraps like `{"ci` and `ty": "Paris"}` from the stream. How do these become something usable?**

Each scrap is the `partial_json` string from one `input_json_delta` event in the Claude Messages API stream. A single fragment is only part of the tool call's input. Append the fragments to one string as they arrive, and when the block closes with a `content_block_stop` event, parse the combined string. Your two scraps join into `{"city": "Paris"}`.

Wrap that parse in error handling. If the tool has fine-grained tool streaming on (`eager_input_streaming: true`), the API sends fragments without validating them, so the finished string is not guaranteed to be valid JSON.